**Q: Every tutorial I've followed builds the `tool_result` message manually, so I took that to be the only option with Claude. True?**

It's one option, and Anthropic's SDK offers another called the tool runner. Consider what the manual version involves for client tools, the ones that run in your application. Claude replies with a `tool_use` block, you run the function, you wrap the output in a `tool_result` block, and you send another request so Claude can answer.

The tool runner lets you skip writing that round trip. The SDK runs your tools and sends their results back to Claude automatically. You still supply the tools themselves. What disappears is the hand-written plumbing between Claude's call and the follow-up request.